**Got a Python template for prompting on keystrokes only, with an easy switch to include mouse clicks?**

This works with the beta computer toolset in the Python SDK. `context.member` is the tool's name, and `ask_user()` is a function you write to ask a person.

```python
from anthropic.tools.computer import BetaComputerConfirmContext

KEYBOARD = {"type", "key", "hold_key"}
CLICKS = {
    "left_click", "right_click", "middle_click", "double_click",
    "triple_click", "left_click_drag", "left_mouse_down", "left_mouse_up",
}
ASK_FIRST = KEYBOARD

def confirm(context: BetaComputerConfirmContext) -> bool:
    if context.member not in ASK_FIRST:
        return True
    return ask_user(f'Allow "{context.member}"?\n{context.input.to_dict()}')
```

Switch clicks on with `ASK_FIRST = KEYBOARD | CLICKS`; the TypeScript form is `new Set([...KEYBOARD, ...CLICKS])`. Be aware that anything missing from `ASK_FIRST` is approved with no prompt, and that includes tools you add to the driver later.